Help-center articles at a pet-sitting marketplace need a walkthrough of what an owner sees when logging in with a Claude account, and the developer is asked to list the steps. For Sign in with Claude, a beta feature, the sequence is:

1. The owner chooses Claude, from the marketplace's connector or its login page, and signs in to Claude.
2. Claude's approval page shows the app's name and what the app asks for. That includes an identifier for the owner's account, plus an email address and name if the marketplace requests them.
3. The owner approves, and the browser returns to the marketplace's server.
4. The app receives a signed ID token carrying those details.

If the marketplace doesn't request the email address and name, the approval page doesn't ask for them.